**Our tool registry has a lint rule that every tool must carry an input schema. The entry for Claude's text editor tool fails it. Is the entry incomplete?**

The entry is complete, and your lint rule needs an exception. Anthropic's text editor tool on the Claude API is schema-less: its input schema is built into Claude's model, so you don't provide one, and you can't modify it. Your rule fits other tools, where the developer supplies the schema that describes the inputs.

For Claude 4 and later models, this is a full definition in the Messages API `tools` array:

```json
{"type": "text_editor_20250728", "name": "str_replace_based_edit_tool"}
```

What you write instead of a schema is the code that carries out the `view`, `str_replace`, `create` and `insert` commands in your own environment.